Lazy AI used its own Claude-powered platform to build and maintain its website and internal tools, according to Anthropic's case study of the company. The platform creates web applications from conversational prompts. Peter Szalontay, Co-Founder & CEO, said that he had built personal projects with it and that "even a large part of Lazy AI was built on Lazy AI!"